What if a Claude Enterprise MCP tunnel shows both problems, a token that no host uses and no Owner recognizes, and your own certificate authority (CA) revoked? The Owner handles it as an unknown token and responds to a compromised tunnel, rather than following the revoked-CA case. That priority comes from the instruction to follow the first case that applies in the step **Compare the list with the tunnel's page**.